Nobody on a subtitle-editing team ever enabled reuse of repeated context, and now they expect a newer model alone to shrink the bill for their coding agent. Much of the recent price movement sits in one category: cache reads, the rate that prompt caching charges for prompt content reused from a prior request. Claude Opus 5.5's token prices are lower than Claude Opus 5's, and the biggest drop is on cache reads. In Anthropic's SWE-bench Pro upgrade comparison, a lower cache-read price accounts for most of Claude Fable 5.1's saving. An agent that resends its history uncached pays the input price and misses that part of the gain. The team should turn on prompt caching first, then test the newer model on its own tasks, using each model's own cache-read price, since that price differs by model.